Years ago, an online chess club's developer wrote a custom glow to mark whichever control the Tab key has reached. Does the new "Sign in with Claude" button need the glow too?

The Claude button for Claude Platform OAuth brings its own focus indicator, set on `:focus-visible`. It is a 2-pixel outline in the text color, 2 pixels out from the button, with a 2-pixel ring in the fill color around the button:

```css
.claude-button:focus-visible {
  outline: 2px solid var(--claude-button-text);
  outline-offset: 2px;
  box-shadow: 0 0 0 2px var(--claude-button-fill);
}
```

The variables supply the right colors for the light or the dark button, and the outline keeps its size when the button is resized. The club's glow rule should skip elements with the `claude-button` class so that it doesn't override this design. Claude Platform OAuth is a beta that can change and might not suit production use.